A warehouse inventory app lets Claude request stock adjustments, and its Go code executes any request that it finds in a reply. The developer realizes that a reply which ended early might hold only half of an instruction, and she doesn't want that one touching stock counts.

The guard is the stop reason, the field that says why a Claude response ended. A manual tool loop in the Anthropic Go SDK should run tools only when `resp.StopReason` equals `anthropic.StopReasonToolUse`, because any other stop reason can cut a tool call off. The loop handles `pause_turn` first, which means a server-side tool hit its iteration limit and the request should be re-sent. Everything else leaves the loop:

```go
if resp.StopReason == anthropic.StopReasonPauseTurn {
    continue // cap these resumes with a counter
}
if resp.StopReason != anthropic.StopReasonToolUse {
    break
}
// now execute the tool calls in resp.Content
```

Finding a tool call in `resp.Content` is therefore not enough to act on it.